Sonnet coverage for on-demand compaction on Microsoft Foundry (hosted on Azure) consists of Claude Sonnet 5.6, Claude Sonnet 5.5 and Claude Sonnet 5. With this Messages API beta, an application asks Claude to summarize a conversation by setting the `compaction` parameter, then continues from the returned summary. Claude Sonnet 4.6 is absent from the Azure-hosted list. Between the two Foundry offerings, it appears only under Microsoft Foundry (hosted on Anthropic).